**Q: I figured an earnings update should include full, comprehensive financial tables. Isn't that what the earnings-analysis skill from Anthropic asks for?**

It asks for the opposite. The format checklist in the skill's best-practices guide, found in the earnings-reviewer plugin of the GitHub repository anthropics/financial-services, calls for 1-3 summary tables and says explicitly that they are not comprehensive tables. Each table needs clear column headers, shading on the header row, and a source line at the bottom. The estimates table has one further requirement: it shows the old figures against the new figures and includes a column for the change between them.